**Can I rewrite what my managed agent sends to the model by using middleware?**

*We run an agent through the Managed Agents API. I'd like an Anthropic SDK middleware to annotate each prompt that the agent sends to Claude while it works. Is that doable?*

No. Middleware is a hook inside your own SDK client: it runs your code before the HTTP client sends a request and after the response arrives. With Managed Agents, that covers the calls your client makes to the Managed Agents API, and you can inspect or replace those requests and responses. The model calls that the agent makes inside its loop never go through your middleware, so you can neither change them nor log them there. Middleware support for Managed Agents is in beta.